**Decision guide: matching your work to a Claude on Google Cloud use case**

Anthropic names four use cases for Claude on Google Cloud, its offering for running Claude models on Google Cloud: AI agents, coding, customer support, and financial analysis. The cases below help a team outside software engineering find where its work fits.

**If your team answers customers,** look at customer support. Anthropic describes this use case as covering ticket triage, complex inquiries, and support workflows that take multiple steps.

**If your team works with financial data,** look at financial analysis. Anthropic frames it as taking teams from entry-level analysis to advanced predictive modeling, and from manual processes to intelligent risk management.

**If you are building an assistant for a large base of business users,** one customer statement is relevant. Andrew McNamara, a Director of Applied AI quoted by Anthropic, said that Claude combined with Google Cloud's Vertex AI helps his company empower millions of merchants with Sidekick, its AI-enabled commerce assistant. He said a lot of merchants describe Sidekick as something that "feels like a lifeline for small businesses."

**If you have chosen a use case but lack deployment experience,** a complimentary certification course covers Claude on Google Cloud from setup to production. It teaches building agents, implementing tool use, and setting up RAG (retrieval-augmented generation), and it awards a certificate upon completion.